**Reading a browser tool call in the Claude Messages API**

Whether a browser tool call came from the model directly or from a server tool acting on the model's behalf is recorded in the block's `caller` field, of type `ToolUseCaller`. The rest of the block identifies the call in the Claude Messages API. For the `close_tab` tool, the fields are:

```
type: "tool_use"
id: string (pattern ^[a-zA-Z0-9_-]+$)
caller: ToolUseCaller
input: BrowserCloseTabInput
name: "close_tab"
toolset_name: "browser"
```

This is `BrowserCloseTabToolUseBlock`. The block with `name` "double_click" and a `BrowserDoubleClickInput` as its `input` is `BrowserDoubleClickToolUseBlock`.